**Q: As an AWS customer I see two Claude Managed Agents offerings. What separates them, and when would I pick the Bedrock one?**

A: The two differ in who operates the service and processes the data. AWS operates Claude Managed Agents for Amazon Bedrock, which Anthropic announced in public preview. Anthropic operates Claude Managed Agents on Claude Platform on AWS and processes the data there. According to Anthropic, the Bedrock option is the right fit for enterprises that need AWS as their data processor or want inference kept in a supported geography. It recommends the Claude Platform on AWS option to teams that want the full Claude Platform.